A meeting-notes product on the Claude API has its own encryption key attached, and its engineer's runbook says, "Everything Anthropic retains is encrypted under our key." A teammate asks whether that sentence has any exception.

It has one. For an organization with a customer-managed encryption key (CMEK), content preservation is a visible key movement. Preservation is the rare case in which Anthropic keeps specific content past the standard retention window. The preserved content is re-encrypted outside the customer-managed key so that the investigation can continue independent of that key. All other retained content remains under the customer's key.

Access Transparency makes the movement visible: a `cmek_preserve` event on the Compliance API Activity Feed is the customer's record that it occurred, with `resource_details.id` identifying the content and `accessed_at` giving the preservation time. The engineer adds the exception to the runbook and points it at those events.